**The nf-core/sarek run finished and now I'm staring at the results folder. Where are the BAMs and the variant files?**

The sarek 3.7.1 reference in Anthropic's Bio-Research plugin shows this layout:

```
results/
├── preprocessing/
│   └── recalibrated/           # Analysis-ready BAMs
│       └── *.recal.bam
├── variant_calling/
│   ├── haplotypecaller/        # Germline VCFs
│   ├── mutect2/                # Somatic VCFs (filtered)
│   └── strelka/
├── annotation/
│   └── snpeff/                 # Annotated VCFs
└── multiqc/
```

Analysis-ready BAMs, named `*.recal.bam`, are in `results/preprocessing/recalibrated/`. Germline VCFs are in `variant_calling/haplotypecaller/`, filtered somatic VCFs are in `variant_calling/mutect2/`, and annotated VCFs are in `annotation/snpeff/`. The layout also includes `variant_calling/strelka/` and `multiqc/` folders.